An engineer at an online tutoring company needs sound, camera, shared slides, spoken words as text and typed messages from each lesson, and she wonders where all those settings belong. The RTMS media types reference in the Zoom plugin, a partner-built plugin in Anthropic's knowledge-work-plugins repository, puts them in one object called `mediaParams`, with one key per media type:

```javascript
const mediaParams = {
  audio: { content_type: 1, sample_rate: 1, channel: 1, codec: 1, data_opt: 1, send_rate: 20 },
  video: { codec: 7, resolution: 2, fps: 25, data_opt: 3 },
  deskshare: { codec: 5, resolution: 2, fps: 1 },
  transcript: { content_type: 5, src_language: 9, enable_lid: false },
  chat: { content_type: 5 }
};
```

The five keys are `audio`, `video`, `deskshare`, `transcript` and `chat`. Her slides belong under `deskshare`, because RTMS treats screen share as separate from regular video. It has its own event, `sharescreen`, and its own settings.